**Walk me through one round trip of browser use on the Messages API, in order.**

A round trip has four moves.

1. Send a Messages API request whose `tools` array includes `{"type": "browser_toolset_20260801"}`, along with a prompt such as "Open example.com/docs and tell me how to get started."
2. Read the response. It ends with `stop_reason: "tool_use"` and holds one or more member `tool_use` blocks, each naming a browser operation. With claude-opus-5-6, that prompt can produce `navigate` followed by `read_page`.
3. Run the calls in your executor, the part of your application that drives the browser and produces tool results.
4. Return one `tool_result` for each block in your next request, echoing `toolset_name` on every result.

The browser is yours throughout, and Anthropic runs none of the actions.